During a late-night incident, Amara asks her chat assistant "what's the status now?" every two minutes. She is the on-call site reliability engineer, and each reply is a snapshot of error rates and log lines that is stale by the time she finishes reading it.

A dashboard of live metrics, logs or system status needs continuous updates, and real-time monitoring is one of the use cases that MCP Apps suit. An MCP App is an interactive HTML interface returned by a Model Context Protocol (MCP) server and rendered in the chat. It maintains a persistent connection and updates the display as the data changes, so Amara watches the numbers move without asking again.

Her team would build the dashboard as a `ui://` resource referenced by the monitoring tool's `_meta.ui.resourceUri` field. Host support for MCP Apps varies by client, so they should confirm that theirs renders it.